**Proof that an MCP tool ran in Claude Code**

Two pieces of evidence show that Claude really called an MCP server's tool: the arguments Claude picked and the text the server sent back. Both are visible when this command prints its line-by-line JSON objects:

```bash
claude -p "Roll three 20-sided dice using the quickstart server and tell me each roll and the total." \
  --allowedTools "mcp__quickstart__roll_dice" \
  --output-format stream-json --verbose
```

Search by tool name, since unrelated calls may come first. The arguments, such as `{"count":3,"sides":20}`, sit in the `input` of the `tool_use` block named `mcp__quickstart__roll_dice`. The server's returned text follows in the `tool_result` block.